When the same people see the same ad repeatedly and stop noticing it, frequency rises and click-through rate (CTR) drops. That is creative fatigue, which new creative fixes and extra money does not. If CTR is strong but conversion is weak, the fault lies with the landing page or the offer, so the ad itself should be left alone. Both readings come from the diagnostics reference of the ad-manager skill in Anthropic's Small Business plugin.